llms.txt is one of the two resources for AI ingestion that Claude Platform lists. It functions as an index of the documentation and is optimized for LLMs, that is, large language models. The file sits at the root of the platform.claude.com domain, with no intermediate path, which makes its full URL https://platform.claude.com/llms.txt.